**If I ask the Beautiful.ai connector in Claude for a deck, do I just get an outline that I have to style myself?**

No. The Claude marketplace listing for Beautiful.ai MCP, the connector for the Beautiful.ai plugin, says the result is a designed deck. Its wording is: "Describe what you need and get a designed deck in your workspace, on your Brand Kit." So your part is to explain in the chat what the presentation should be. According to the listing, the connector then delivers a presentation that is already laid out, placed in your workspace, and built on your Brand Kit. From there you can continue editing that deck in the same conversation.